**Putting together a dependency list for a multi-cloud .NET project that uses Claude. Can someone list the platform packages and flag the ones that are beta?**

The official Anthropic C# SDK splits its cloud platform support into separate NuGet packages:

| Platform | NuGet package | Note |
| --- | --- | --- |
| Amazon Bedrock | `Anthropic.Bedrock` | |
| Claude Platform on AWS | `Anthropic.Aws` | Beta |
| Microsoft Foundry | `Anthropic.Foundry` | |
| Claude Models on Google Cloud (Google managed) | `Anthropic.Vertex` | |
| Claude Models on Google Cloud (Anthropic managed) | `Anthropic.GoogleCloud` | Client is in beta |

Two entries are beta: Claude Platform on AWS, and the client for the Anthropic-managed Google Cloud offering. AWS and Google Cloud each show up twice, so match the package to the exact offering that you use and not just to the cloud vendor.